# Briefing: checking what already exists in Claude Tag

The Claude Tag beta API lets an organization check whether a Slack workspace, a Slack channel or a Bundle is already in place. A Bundle is an object that can grant Claude Plugins, repositories, credentials and domains.

**Workspaces.** `GET /v1/organizations/claude_tag/slack_workspaces` returns the set-up workspaces the organization owns, sorted newest first by `created_at`. Supplying `slack_workspace_id`, the workspace's Slack identifier, turns the list into a lookup. The `data` field contains the workspace if it is set up and is empty if it is not. A workspace belonging to a connected Slack Enterprise Grid is the exception, answering 404 until someone sets it up.

**Channels.** `GET /v1/organizations/claude_tag/slack_channels` works within one workspace. Adding `slack_channel_id` finds a single channel by its Slack identifiers. An empty `data` means the channel is not set up. The parameters `limit` and `page` have no effect in this mode.

**Bundles.** `GET /v1/organizations/claude_tag/bundles` returns the organization's Bundles with the most recent `created_at` first. Bundles that Claude Tag manages for itself do not appear.

The Bundle list has a particular role in retries. Names do not identify a Bundle uniquely, because two Bundles can carry the same `display_name`. Repeating `POST /v1/organizations/claude_tag/bundles` therefore produces a duplicate. When a create request times out or returns a 5xx error, the caller should pause briefly and list the Bundles before sending it again.